**`OTEL_EXPORTER_OTLP_ENDPOINT` and `OTEL_SERVICE_NAME` for a hosted Claude Agent SDK agent**

These two environment variables send a hosted agent's telemetry to your OpenTelemetry collector. The Claude Agent SDK emits OpenTelemetry spans for every turn and every tool call, and the variables say where those spans go and what service name they carry. For the Python research agent in the Claude Cookbook notebook "Hosting your agent", set them in `docker-compose.yml`, in `modal_app.py`, or in the Kubernetes Deployment, depending on the host. The agent's HTTP server, `server.py`, stays unchanged.

```
OTEL_EXPORTER_OTLP_ENDPOINT=http://your-collector:4317
OTEL_SERVICE_NAME=research-agent
```